**Q: I want a human to approve key presses but let ordinary typing through. How can my code tell which one Claude's browser use tool is asking for?**

Look at the `name` on the `tool_use` block. In the Claude API's `browser_toolset_20260801`, every operation is a separate member tool, so a key press arrives as `key` and text entry arrives as `type`. Confirm that the block also carries `"toolset_name": "browser"`, which marks it as a browser call:

```json
{
  "type": "tool_use",
  "id": "toolu_01FkP8rTz6uYh2mNq4LsXw7v",
  "name": "key",
  "toolset_name": "browser",
  "input": { "text": "Enter" }
}
```

The `input` object won't settle it. It holds only that member's parameters and has no `action` field, and both `type` and `key` use a `text` parameter.